Quote turnaround is the metric for the first step of the RFQ-to-quote chain, called Chain 1, in Anthropic's Claude for Manufacturing plugin. The chain takes a customer's request for quote through skills in order: the first step feeds `data-consolidate`, and `quote-build` follows after that. The skill at that opening position, responsible for reading the incoming inquiry, is `customer-inquiry-intake`.